Every organization on Claude Platform on AWS uses one and the same service principal, `aws-external-anthropic.amazonaws.com`. A KMS key policy for a customer-managed encryption key (CMEK) therefore needs a condition that narrows this principal's access to the workspaces in your own organization's AWS account. The sample policy grants the principal access in two statements, one for `kms:DescribeKey` and one for encryption and decryption, and neither should lose that condition, which is `aws:SourceArn`.